**Worked Example: Reviewing a Messaging App**

The figures here are hypothetical. The reasoning follows the metrics-review skill in the product-management plugin of Anthropic's knowledge-work-plugins repository.

**Choosing the count.** Messaging is a daily-use product, like email, so the skill points to DAU (daily active users). A project management tool would call for WAU (weekly), and tax software or travel booking for MAU (monthly).

**Computing stickiness.** With 11,000 DAU and 20,000 MAU, the DAU/MAU ratio is 0.55. Anything above 0.5 indicates a daily habit, while a ratio below 0.2 would suggest infrequent usage. Because the skill puts trend ahead of the absolute number, the reviewer also checks the direction of active usage and splits power users from casual users.

**Reading retention.** Retention is the percentage of users who started in period X and are still active in period Y. Suppose one signup cohort shows D1 at 40%, D7 at 33%, D30 at 31% and D90 at 30%. Those checkpoints ask, in order, whether the first experience was good enough to bring users back, whether a habit formed, whether users are retained long-term, and whether they are durable.

The sharp initial drop-off signals an activation problem. The later flattening is good, since it shows a stable retained base. A steady decline would instead have signaled an engagement problem. The skill also advises segmenting by activation behavior, such as completing onboarding or using a given feature.

**Acting on it.** The team tracks activation rate for every signup cohort, measures time to activate (faster is almost always better), and builds onboarding that guides users to the activation moment, when they first experience the core value. A/B tests of those flows are judged on retention, not just activation rate. If newer cohorts retain better than older ones, the product improvements are working.